An engineer maintains one internal Claude assistant for a whole company. The design team hands her several pages of visual rules and asks her to add them to the standing instructions sent with every conversation. Anthropic's article "Improving frontend design through Skills" (November 12, 2025) argues against placing such guidance in the system prompt. Every request would then carry the frontend design context, including requests to debug Python, analyze data or write emails. Anthropic says that too many tokens in the context window can degrade performance, and that keeping the window lean and focused is extremely important for getting the model's best work. The alternative it recommends is a skill: a document of instructions kept in a designated directory, which Claude reads only when a design task calls for it.